Step five of the Zoom plugin's Meeting SDK React Native runbook, "Confirm Cleanup + Upgrade Posture", covers teardown and releases for a Zoom Meeting SDK app. It says to leave the meeting and release SDK resources cleanly, and to remove listeners and subscriptions during component or app teardown. Before release updates, the developer should re-check Zoom's quarterly version enforcement windows. The runbook belongs to the partner-built Zoom plugin for Claude.